**Is there a cap on the key I pass to Claude Tag from a PEM file? I assumed secrets top out at 8 KB like passwords.**

Keys get more room: 65,536 bytes. In the Claude Tag API (beta, Claude Enterprise organizations only), that limit applies to `private_key` on an `oauth2_jwt_bearer` Bundle credential and to `key` on a `gcp_service_account_key` credential. The 8,192-byte limit belongs to `password` and header values. An oversized key returns `400` with no error code, so a check in Python before sending is useful:

```python
from pathlib import Path

private_key = Path("private-key.pem").read_text()
if len(private_key.encode()) > 65536:
    raise ValueError("private_key is over 65,536 bytes")
```

`private_key` must also be an unencrypted RSA private key in PEM format.